**What ends the whole search? We've picked a model, effort level and prompt for our Claude app and are about to run the final confirmation.**

The result of that run, the joint confirm, ends an eval-driven cost-reduction search either way. If it passes its gates, the criteria the configuration must meet, you ship.

If it fails, report the best gated configuration honestly and stop there. Don't treat the confirm run's data as fresh material for another round of searching, such as tweaking the prompt against the cases that failed and confirming again. Agree on both outcomes with your team before the run: a pass means shipping, and a failure means an honest report of the best configuration that did clear its gates.